Some lines that served an older model become liabilities once a prompt runs on Claude Opus 5. Wording like "use a subagent to verify" or "include a final verification step for any non-trivial task" produces over-verification and wasted tokens. Phrases like "re-verify before responding" and "double-check your answer" stack on top of checking that the model does unprompted, with no gain in results. And in an integration that has thinking turned off, a rule forbidding thinking or reasoning makes internal XML tags more likely to leak into replies. Remove all three groups when migrating: verification steps, re-check requests and, with thinking disabled, no-reasoning rules.